All AI traffic at Hana's insurance-software company passes through an in-house proxy before it reaches Azure. As platform engineer, she wants the desktop app to follow the same route instead of calling Azure AI Foundry directly.

Claude Desktop on 3P supports this with `inferenceFoundryBaseUrl` ("Azure AI Foundry base URL"), a string key available since version 2.110.0. It takes the full base URL of a gateway or proxy in front of Foundry, path included, and replaces `https://RESOURCE.services.ai.azure.com/anthropic`. Hana sets it to her proxy's address with its complete path, and keeps `inferenceFoundryResource` set as well.

The key should point only at a gateway or proxy that her organization runs. Requests carry the credential that the app would send to Foundry: the user's Entra ID token, the API key or the helper script's output. Whatever server the URL names receives that credential.